Claude Design, Anthropic's product in which a user describes a visual and Claude builds a first version, connects with eight outside tools named on its product page: Adobe, Canva, Gamma, Lovable, Miro, Replit, Vercel, and Wix. The connections exist so that designs, prototypes, and files can move between the tools a team already uses.